**Which part of my prompt to Claude should I spend the most time on?**

Spend it on the first line. The opening line is the most important part of the entire request you send to Claude, because it sets the stage for everything that follows. Getting that line right can dramatically improve your results.

In practice, use the first line to say what Claude's task is, in simple language and as an instruction. "Write three paragraphs about how solar panels work" is a good model: it opens with an action verb and names the exact thing to produce. If you have limited time to revise a prompt, start with that opening sentence.